Three minutes before the next call is the reading time that one litigation rollup is designed around. In that window, counsel should be able to scan what they currently own, what needs attention and what is slipping. A lawyer gets this by asking "how many open matters" or "where do we stand", or by requesting a status across all active matters, which are the requests intended for `/portfolio-status`, a skill in the litigation-legal plugin of Anthropic's claude-for-legal repository.